Refunds and seat exchanges go to different teams at a concert ticketing company, but fans describe both with phrases like "I can't make Saturday." The developer has pasted sample messages for each category into a prompt for `claude-haiku-5-5` on the Claude API, and newly worded messages still cross over.

Examples paired with their underlying intent (what the customer wants) are the first fix for indirect requests. For particularly nuanced intents, the prompt should also say what sets each one apart, so that Claude can apply the same distinction to tickets it has no example for. In a Python SDK project, that is extra text in the classification prompt:

```python
distinctions = """
Refund: the fan wants money back and does not want another date.
Exchange: the fan still wants to attend, on another date or in another seat.
"""
```